**My before/after report uses failed request counts, measured on a fresh batch of conversations. Reviewer rejected it. What should it show?**

Two numbers, taken from the same conversations. In a Claude API preserved-thinking migration (Claude Fable 5.2, for instance), wait until `prefix_diff.py` shows no edits on the first-break pairs, the request pairs where each conversation's thinking first broke. Then re-run the replay probe on the slice you measured before, meaning the same set of replayed conversations. Report the share of conversations with a break and the turn of the first break, each compared with the last state you kept. Request counts overstate the damage, because one stale thinking block fails again on every later request that replays it.